Someone at a video-hosting company marks a security control complete, but the next day's results show that control failing with no sign-off attached.

The Compliance API's daily Security posture check separates two cases for a newest `attested`, `changed`, or `renewed` activity with `completed` and a `null` `attestation`.

Row 6 is urgent. The activity's `created_at` is later than your first run (the `evaluated_at` of the organization's first 200 response), and on the first run that compares the activity, `status` is `failed` with a `current_value`. The Security posture page may show a failing check as Passed. The verdict is Look into: flag it for review with no wait.

Row 7 applies when row 6 does not fit and `status` is neither `not_attested` nor `failed` with a `null` `current_value`. It is Expected, because the response never shows that attestation.